**Giving Claude a note along with a tool result in Claude Code**

A hook that runs before a tool call in Claude Code can approve the call, state a reason, rewrite the input and pass Claude a note, all in one JSON response. The note, for example a warning that the current environment is production, reaches Claude's context next to the tool result. On the `PreToolUse` event, everything nests under `hookSpecificOutput`, and the string field for the note is `additionalContext`:

```json
{
  "hookSpecificOutput": {
    "hookEventName": "PreToolUse",
    "permissionDecision": "allow",
    "permissionDecisionReason": "My reason here",
    "updatedInput": {"field_to_modify": "new value"},
    "additionalContext": "Current environment: production. Proceed with caution."
  }
}
```